To make repeated runs update the same agents and related resources instead of creating new ones, a developer using Anthropic's ant CLI needs to commit a lockfile to the repository. This holds for later runs on a local machine and for runs in CI (continuous integration). The command that writes the lockfile is shown here:

```
ant apply
```

The file to commit is named `claude-lock.json`.